Oldest chats come first when a Claude Enterprise organization pages through its chat list in the Compliance API. The ascending order follows whichever field `order_by` names (`created_at` unless another is given), and `id` settles any tie. Each List chats response includes three pagination fields: `first_id`, `last_id` and `has_more`. Moving on to more recent chats means copying `last_id` into the next request, in the parameter called `after_id`.